`enforceAnthropicSignIn`, which makes Claude Code v2.1.329 or later require a claude.ai login on Anthropic's API or an Enterprise Admin Console sign-in, has managed scope only. Put it in a managed settings file, where it applies even beneath server-managed settings. On a machine that also has an MDM policy, set it in that policy. Claude Code ignores the key in server-managed settings, HKCU, and policy helper output. An example `managed-settings.json`:

```json
{
  "forceLoginOrgUUID": "xxxxxxxx-xxxx-xxxx-xxxx-xxxxxxxxxxxx",
  "enforceAnthropicSignIn": true
}
```